**Q: Email Agent Demo from Anthropic: installed, `.env` filled in. How do I launch it, and where does it show up?**

Start it from the `sdk-demos/email-agent` folder with the dev script:

```bash
bun run dev
# or npm run dev
```

Use the first form with the Bun runtime, or `npm run dev` if you are on Node.js 18+. The Email Agent Demo is used through a web browser, so once it is running, open `http://localhost:3000`. Keep it on your personal machine. This demonstration email client, powered by Claude and the Claude Code SDK, has no authentication or multi-user support, stores email credentials in plain text environment variables, and is intended for local development only.